**Q: When I list chats through Anthropic's Compliance API, what comes back and in what order?**

`GET /v1/compliance/apps/chats` returns chat metadata, with filtering capabilities for targeted compliance review. Results are sorted chronologically in ascending time order by the `order_by` key, so earlier chats come first. When two chats share the same value for that key, the tie is broken by id.

The listing covers metadata. For the messages in a particular chat, use `GET /v1/compliance/apps/chats/{claude_chat_id}/messages`, which retrieves that chat's message history and file metadata.